Two developers on a craft brewery's batch-log assistant need Claude API calls from C# to carry a custom HTTP header. One of them first typed `new AnthropicClient { ExtraHeaders = ... }`, which doesn't compile.

The Anthropic C# SDK has two working routes. `ClientOptions.ExtraHeaders`, passed to the constructor, puts the header on every request that client sends. `WithOptions` does the same on a copy of a client, and the original client is unchanged. The choice depends on whether all of the brewery's calls need the header or only those made through the copy.

```csharp
using System.Collections.Generic;
using Anthropic;
using Anthropic.Core;

// Route 1: every request from this client
AnthropicClient client = new(new ClientOptions
{
    ExtraHeaders = new Dictionary<string, string> { ["anthropic-workspace-id"] = "wrkspc_..." },
});

// Route 2: a copy with its own headers
var copy = client.WithOptions(options => options with
{
    ExtraHeaders = new Dictionary<string, string> { ["anthropic-workspace-id"] = "wrkspc_other" },
});
```